**Q: The API we want to integrate only publishes a Swagger 2.0 spec. I assume I need to convert it by hand before the CrowdStrike Falcon Foundry plugin for Claude can use it?**

A manual conversion isn't needed. The CrowdStrike Falcon Foundry plugin converts Swagger 2.0 specs to OpenAPI 3.0 automatically, and it does so by way of this tool:

```
npx swagger2openapi
```

Two conditions come with that step. Node.js is required, and the conversion makes a network call to the npm registry. Before relying on the automatic conversion, check that Node.js is installed on the machine where the plugin runs and that the machine can reach the npm registry.